**Self video in the wrong place on the page**

In a Zoom Video SDK web app, the user's own video can show up far down the page and not in its tile. The Zoom plugin's troubleshooting guide traces this to a mismatch between the container's CSS or DOM and the elements inserted by the SDK. The correction gives the `video-player`, `canvas` and `video` children explicit sizing and mounts the video inside `video-player-container`.

```css
video-player-container video-player,
video-player-container canvas,
video-player-container video {
  width: 100%;
  height: 100%;
  display: block;
}
```